After three messages describing a drone that drifts to the left, a pilot leaves the manufacturer's support chat to look up the firmware page. Back in the chat, the Claude-powered agent greets the pilot as a stranger and asks what the problem is.

What the deployment lacks is context retention: maintaining the context of a conversation when a user navigates away and returns. It is important for continuity in conversations, and it belongs among the characteristics of the API service that a real-time Claude support chatbot requires, next to Server-Sent Events (SSE) and caching. The manufacturer's developer builds it into the HTTP service that accepts user input and returns the Assistant response, so that the returning pilot continues from the drift problem already described.